Minimizing risk is one job of a trial's eligibility criteria, so the risks of the study intervention should shape how inclusion and exclusion criteria are drafted. Those criteria should also spell out which participant characteristics are needed for entry and name the particular lab tests or clinical characteristics that will decide enrollment or exclusion. The NIH/FDA protocol template in Anthropic's clinical-trial-protocol skill (anthropics/healthcare) sets out these points as guidelines for its Sections 5.1 and 5.2.